The Raw Data entitlement is a Zoom account setting that the Zoom plugin's Meeting SDK Bot (Linux) guide lists as a prerequisite for a Meeting SDK bot, a bot that joins meetings as a visible participant and accesses raw audio and video. The guide says to enable it under Admin → Account Settings → Meeting → "Allow access to raw data".